The grey header bar in a hillclimb eval report on Claude Platform tells a reader where the data came from. It draws on four values: the data directory's relative path (`path`), a number of files (`n_files`), a sha256 computed over sorted (relpath, file-sha) pairs (`content_sha`) and an ISO 8601 timestamp (`generated_at`). These provenance values live together in an optional object named `source` at the top level of `state.json`, the file that the adapter hands to the renderer.